Components that restart after being stopped, or edits that revert, can disrupt a rollback of self-hosted Claude Managed Agents on Kubernetes. The cause can be a deployment management tool acting without being asked. Disable that behavior for the rollback, and enable it again only once the deployment is fully running and the tool's source agrees with what was deployed. The feature to switch off is automated sync, in a tool such as Argo CD.